**Briefing: What Slack's Engineers Have Said About Working With Anthropic**

*Background.* Slack is a Salesforce company. Anthropic's customer case study classifies it as a large North American software business, describes it as "the agentic work operating system," and reports that it teamed up with Anthropic as a key AI collaborator. The product listed for the relationship is the Claude Platform, and Slack's AI features are built on Claude models. Three Slack engineering staff members appear by name.

*Ananya Helmich, VP of Software Engineering, on customer-facing work.* Helmich called Anthropic "instrumental" as Slack built its AI solution. In her telling, the "exceptional quality and high performance of Claude models" are what empower Slack to build AI-driven solutions that make a difference for its customers.

*Samuel Messing, VP of Engineering for search and AI, on development speed.* His statement reads: "Slack's close collaboration with Anthropic has helped our Engineering and Product teams accelerate prototyping and model testing." He also said: "By leveraging Claude's advanced AI capabilities, we've been able to create meaningful improvements across the Slack platform."

*Robert Ansel, Staff Site Reliability Engineer, on internal tooling.* Ansel said the team uses Claude Code to fix bugs and help teams move faster. Claude Code is Anthropic's agentic coding tool, which understands a codebase, edits files and runs commands. His remark is paraphrased in the study, whereas the two vice presidents are quoted directly.

*How the three differ.* Helmich's comment concerns what Slack delivers to customers, Messing's concerns how quickly Engineering and Product teams prototype and test models, and Ansel's concerns the use of a coding tool in engineering work.